Payments, workflows, user permissions, layouts, forms and widgets are all parts of an app that can be set up from a Claude chat, with no code written, according to one connector's marketplace listing. The same listing says the finished app can be published and shared from there too, so the user does not need to leave the conversation. These capabilities are claimed for Jotform App Builder.